The Skills over MCP switch is an admin setting, found under Connectors, for Anthropic's beta that lets MCP servers deliver skills alongside their tools. It applies only to an organization's connectors. MCP servers that members add directly in Claude Code are outside its reach. On Team and Enterprise plans, skills from those directly added servers work only if managed settings turn them on for members who sign in with /login.